**Is Claude Cowork mostly a sales tool? I support our marketing ops and legal teams and wonder whether it has anything for them.**

It isn't limited to sales. Marketing ops teams can use Claude Cowork to run a weekly review that preps itself. Legal teams can use it to answer fast questions on past decisions.

Claude Academy has a 15-minute tutorial for each: "Using Claude Cowork for marketing ops: run a weekly review that preps itself" and "Using Claude Cowork for legal: answer fast questions on past decisions." Both build on what Cowork is for, which is handing work to Claude: you brief it on a task, step away, and come back to results that are ready for your review.